Rafael, a student writing his first automation for Claude Code, wants a script that approves Claude's request to run a linter and makes sure the command is exactly `npm run lint`. He knows which fields he needs but isn't sure how to arrange the JSON.

His script is a `PermissionRequest` hook, which Claude Code runs when it is about to ask for permission to use a tool. The `decision` object doesn't sit at the top level of the output. It is nested inside `hookSpecificOutput`, next to `hookEventName`:

```json
{
  "hookSpecificOutput": {
    "hookEventName": "PermissionRequest",
    "decision": {
      "behavior": "allow",
      "updatedInput": {
        "command": "npm run lint"
      }
    }
  }
}
```

Here `behavior: "allow"` grants the call, and `updatedInput` rewrites the command before execution. Because `updatedInput` replaces the whole input object, any other field Rafael wants to keep must appear there too.